# The `settings.read` hook in Claude Code mods

A hook in a Claude Code mod is an event handler, registered with `on(eventName, handler)`, that receives the mods API as `$`, the event as `e`, and the next handler in the chain as `next`. The `settings.read` event lets a mod stand between settings and whoever is reading them. Its hook can alter the settings that Claude Code or a mod gets, or turn the request down.

Two kinds of reader trigger the hook. One is a mod that calls `$.settings.read`. The other is Claude Code itself: the hook first runs when Claude Code merges the session's settings, which happens after the session's mods have loaded, and it runs again when settings or loaded plugins change. Running on Claude Code's own reads requires Claude Code v2.1.304 or later.

The event shows where the settings come from. `e.layers` is an array with one `{ source, settings }` object for every source that is in use and holds settings. It is ordered from lowest precedence to highest: `plugin`, `user`, `project`, `local`, `flag`, `policy`. This field also needs v2.1.304 or later, and it is empty under `claude plugin test`.

A hook has three ways to answer:

- **Leave the settings alone** by returning the result of `next(e)` unchanged.
- **Change them** by returning `{ value }`.
- **Refuse the request** by returning `{ deny: reason }`.

One environmental limit applies. On a Team or Enterprise login, or on a managed machine, Claude Code's built-in guard can skip the `settings.read` hook of a mod that you install yourself or load with `--plugin-dir`.